A deploy of the Claude Gateway Terraform example for Cloud Run (anthropics/claude-code) fails when the OIDC client secret has no version, because the Cloud Run service mounts `latest` of that secret. Terraform creates both the secret and its version from one required variable, `oidc_client_secret`, set in `terraform.tfvars`. The same file also holds `project_id` and `region`, along with `image_tag`, which the user sets once the gateway image has been built and pushed.